Wen, a data engineer, has written a validation shell script for a Claude Code plugin. She knows that it should be triggered by an event, but she doesn't know how the JSON that connects the two is shaped or where the script belongs.

The plugin-structure skill in Anthropic's plugin-dev plugin gives an example configuration for hooks, which are a plugin's event handlers. An event name maps to an array of entries, and each entry has a `matcher` and a `hooks` list:

```json
{
  "PreToolUse": [{
    "matcher": "Write|Edit",
    "hooks": [{
      "type": "command",
      "command": "bash ${CLAUDE_PLUGIN_ROOT}/hooks/scripts/validate.sh",
      "timeout": 30
    }]
  }]
}
```

The handler here has a `type`, a `command` and a `timeout`. In the skill's example layout, hook scripts such as `validate.sh` and `check-style.sh` sit in `hooks/scripts/`, beside `hooks/hooks.json`. Wen puts her script in that directory and follows the same shape.